**The `email_starred` event**

`email_starred` fires when an email is starred in the email-agent demo from `anthropics/claude-agent-sdk-demos`. A listener (a TypeScript file exporting `config` and `handler`) that subscribes to it receives the `Email` object and a `ListenerContext`. The example `starred_follow_up` lowercases the sender, stops unless the result contains "boss" or "client", and otherwise raises a high-priority notification.

```typescript
export async function handler(email: Email, context: ListenerContext): Promise<void> {
  const from = email.from.toLowerCase();
  if (!from.includes("boss") && !from.includes("client")) return;

  await context.notify(`Starred important email from ${email.from}`, { priority: "high" });
}
```